Same-day turnaround is how quickly an abstractor's explanation of a wrongly extracted registry data point becomes a shipped prompt revision at Carta Healthcare. Abstractors are the trained specialists who turn patient records into registry data. According to Anthropic's "How startups build with Claude" article dated April 8, 2026, the pace follows from prioritizing context engineering early on, that is, building the pipeline that assembles the right information for the model at runtime. The revised prompts go into Lighthouse, Carta Healthcare's abstraction platform, which uses Claude.